`compliance_api_accessed` is the Activity Feed activity type used to audit a leaked Compliance Access Key or Admin API key in the Claude Compliance API. Delete the leaked key immediately, then scope the Activity Feed query with this parameter:

```
activity_types[]=compliance_api_accessed
```

In the client, keep the activities whose `actor.type` is `api_actor` and whose `actor.api_key_id` matches the compromised key. Also rotate any downstream credentials that the leaked key could reach.